**Replaying a merged pull request as a test**

To replay a finished task against Claude Code, record the last commit before the pull request in `from`, the request in `prompt`, the folders open to edits in `may_change`, and a `name` and `source`. Then define acceptable work in `checks`, each a `name` with a `run` command: tests, lint, a policy script, or a diff confirming that existing tests lost no line.

```json
"checks": [
  { "name": "tests pass", "run": "make test" },
  { "name": "lint clean", "run": "make lint" },
  { "name": "no line removed from existing tests", "run": "! git diff HEAD -- claims-api/tests | grep '^-[^-]'" },
  { "name": "no pii in logs", "run": "scripts/check-endpoints.sh claims-api/routes/status.py" }
]
```

This excerpt is from the JSON eval `evals/status-no-pii-in-logs.json` in Claude Academy's AI-native SDLC playbook.